**Q: How does a math plan from the `k12-lesson-plan-creation` skill identify what students should have learned beforehand?**

With the Learning Commons Knowledge Graph connected, this skill from anthropics/k12-teacher-skills looks backward along the standards progression, starting from the lesson's standard. It passes the standard's identifier, `caseIdentifierUUID`:

```
find_standards_progression_from_standard(caseIdentifierUUID, direction="backward")
```

From the result, Claude is told to extract the single primary prerequisite standard, word for word, and use it in the LEARNING GOAL section of the plan. The skill labels this step non-negotiable and calls not naming the prior standard a critical failure.